About $60 million of capital was avoided when a planned new plant became unnecessary, according to an Anthropic customer story. The existing line, which makes polyester mat for shingles, had been short of capacity. After work with AI and Claude, the company reported 95% fewer restarts, roughly one per 1.2 million square feet of mat, along with higher speed and 95 percent uptime at the time of the interview. These results were reported by TAMKO Building Products for its Columbus, Kansas, production line.